**What actually happens after I hand Claude Code a task and press enter?**

Claude starts what Claude Code calls the agentic loop, a cycle with three phases: gather context, take action, and verify results. The cycle repeats until the task is complete. Don't picture three rigid stages with hard boundaries, because the phases blend together in practice.

Tools are in use the whole way through. Claude might search files to understand your code, which is context gathering. It might edit files to make a change, which is taking action. Running tests to check its own work is verification.